Tool calls and tool results are the only view the Compliance API gives of network activity in a cloud session that continues a Claude Enterprise chat. In a chat message's `content`, they appear as `tool_use` blocks (the tool's `name` and `input`) and `tool_result` blocks (the output). No endpoint lists the network connections that the session attempts, so whatever those returned calls and results don't show is not visible.